**Q: Why would we pick the Enterprise Admin Console over MDM for Claude Desktop on our cloud provider, and what's the catch?**

Evaluate the console first for Claude Desktop on 3P (third-party provider). You run no server and push no profile for each change, and you get SSO, SCIM, per-group policies, and Claude in Chrome.

The catches are these. Its inference connection applies to the whole organization, and users hold an Anthropic account for sign-in. Devices need `api.anthropic.com` at every launch, and without it the app can't connect to your provider until that host is reachable. Sign-in also needs `claude.ai`, `hcaptcha.com`, and `*.hcaptcha.com`.